A translational scientist on a target selection committee, weighing candidates for an anti-inflammatory programme, needs a target's safety profile to inform risk-benefit discussions. Putting the question "Are there known safety events associated with targeting PTGS2?" to Claude brings back safety findings from several sources, which can be examined more closely and set beside those of other targets. Claude obtains them from the Open Targets Platform with the Open Targets connector.